**Q: What's the one correct technique for building a Claude summarizer? I'd like to pick the best method and a single metric and be done.**

There isn't a single method to pick, according to the Claude Cookbook guide "Summarization with Claude" (August 2024). Its conclusion is that building a perfect summarization system, and an evaluation framework to test it, is an art that needs a combination of methods to succeed. On the generation side, that means mixing clear prompts, examples, guided summarization for domain-specific documents and strategies for long documents. On the evaluation side, the guide combines automated metrics such as ROUGE scores, regular expressions and task-specific criteria. It notes that the most effective approach is often a tailored mix suited to the particular summarization task.